Aiko builds internal software for a logistics firm and wants to give the agent in the computer-use-best-practices project, part of Anthropic's claude-quickstarts repository, a new capability of her own. She needs to find the common pattern the existing capabilities follow and how they hand back text or pictures.

Both answers sit in `computer_use/tools/`. The file `base.py` defines `Tool`, an abstract base class (ABC), together with `ToolCollection`. The file `result.py` defines `ToolResult` and helpers for building image and document content blocks.

The directory suits this kind of reading because every computer-use and browser-use tool the model sees is fully specified there, including the exact name, description and JSON schema sent in the API call. Aiko begins with `base.py` for the shape of a tool and `result.py` for its return value.